Some processing simply cannot be squared with a company's stated privacy commitments or with a lawful basis, and in that case Claude is told to say so plainly and propose no workaround. Where a fix exists, there are two routes: change the activity's design to remove the conflict, or amend the privacy policy to cover the processing after reviewing whether the amendment is consistent with lawful basis. These instructions, along with naming the conflicting commitment or principle, shape the STOP output of `/privacy-legal:use-case-triage` in Anthropic's claude-for-legal repository.